At a hospital network, a scheduler pastes a patient's record into the wrong Slack channel, one where Claude has been added to help with facilities requests. The administrator who spots it needs to know what to do next.

The channel uses Claude Tag, Claude working in Slack on Team and Enterprise plans, which is not a HIPAA-eligible service under Anthropic's Business Associate Agreement and retains channel memory and session transcripts. When protected health information (PHI) reaches a channel, follow Anthropic's steps for PHI posted where Claude can read it. Carry them out alongside the organization's own incident-response, HIPAA, retention and legal-hold obligations. When emailing Anthropic as part of those steps, leave the PHI itself out of the message. The administrator should also know that no control deletes a single thread's transcript, and deleting a memory file doesn't delete transcripts.